**Which tools in the Robin (Workplace) integration handle desk booking, and how are they named?**

The tools listed for the Robin (Workplace) integration for Claude share the prefix `graphql-mcp-server-`, followed by a description of the action. The desk-booking tools include these four:

```
graphql-mcp-server-find-available-desks
graphql-mcp-server-check-desk-availability
graphql-mcp-server-book-desk
graphql-mcp-server-end-or-cancel-desk-reservation
```

Their names line up with desk-booking features the Robin (Workplace) listing describes: finding a free desk for a day or time window, checking whether specific desks can be booked, booking a desk, and cancelling a reservation. The integration's workplace planning tools use the same prefix.